**Which feature tells me an Anthropic employee opened our data?**

*I don't know the name to search for. We have workspaces on Claude Platform, some writing to our own bucket, plus a few on Claude Platform on AWS.*

Search for Access Transparency. It records access to your data by Anthropic personnel, limited to the things it covers. Two details affect your mix of workspaces. On Claude Platform, data held in customer-owned storage, such as the bucket used by Enterprise Frontier Safeguards (EFS, in beta), has no Access Transparency record. On Claude Platform on AWS, the feature turns on for one workspace at a time, so check each workspace separately instead of assuming that one being on covers the rest.